**Why do the Claude for Office label rules ask for those long ID strings instead of the name I see in Purview?**

The strings are the GUIDs of your Microsoft Purview sensitivity labels, and `access_policies` statements match on them with the identifier type `mip_label_guid`. The reason is stability: a GUID stays the same across renames and locales, so a rule keeps pointing at the same label when its displayed name changes. An identifier looks like this:

```json
{ "type": "mip_label_guid", "equals": "<guid>" }
```

You need not always collect them. If every rule you write matches on a file path rather than a label, the step of gathering GUIDs can be skipped.